**Two mistakes in one access review**

While pruning permissions in Google Cloud, a contractor for a bike-share app edited the grants on a bucket and removed a custom role that looked unused. The app's Claude help assistant stores its safety data there, and new files have stopped arriving.

This Cloud Storage bucket is customer-owned storage for Enterprise Frontier Safeguards (EFS, in beta), and the two mistakes need different repairs. For changed grants or settings, apply the Terraform setup again with the same values, and check that the plan destroys nothing. An apply doesn't restore a deleted custom role, so run this within 7 days:

```bash
gcloud iam roles undelete
```

The data deadline is tighter than the role's. Restore the bucket within about 46 hours of a request whose write failed, or that data can be lost.